**Q: I'm writing a client for Zoom Phone's dashboard call log endpoints, and my notes have both `call_id` and `callId`. Did I copy one down wrong?**

Both spellings appear in the Phone API reference of the partner-built Zoom plugin in Anthropic's knowledge-work-plugins repository, on different paths. The call details path uses `call_id`, and the call QoS (quality of service) path uses `callId`.

```
GET /phone/metrics/call_logs                listCallLogsMetrics
GET /phone/metrics/call_logs/{call_id}      getCallLogMetricsDetails
GET /phone/metrics/call_logs/{callId}/qos   getCallQoS
```

The first request lists call logs, the second gets call details from the call log, and the third gets call QoS. All three belong to the Dashboard tag, and the names on the right are their operation IDs.